Two tickets land on the developer of a PHP greeting-card generator. One asks for an undocumented field on the existing Claude message call. The other asks for a call to an undocumented API path.

The Anthropic PHP SDK has a separate route for each. For the extra field, `RequestOptions::with()` offers `extraQueryParams`, `extraBodyParams` and `extraHeaders`, which add parameters to a request on any endpoint:

```php
use Anthropic\RequestOptions;

$message = $client->messages->create(
    maxTokens: 1024,
    messages: [['role' => 'user', 'content' => 'Write a birthday rhyme']],
    model: 'claude-opus-5-6',
    requestOptions: RequestOptions::with(
        extraBodyParams: ['my_body_parameter' => 'value'],
    ),
);
```

For the path, `$client->request(...)` takes `method`, `path`, `query`, `headers` and `body` as named arguments. It reaches an undocumented endpoint while keeping authentication, retries and the client's other features, so the developer doesn't need a second HTTP setup.